An exporter's IP counsel has registered a mark in a country new to the company, and the tracking tool has no renewal rules for it. The portfolio skill in the ip-legal plugin of Anthropic's claude-for-legal repository handles this with its custom rules capture. When a jurisdiction isn't built in, the skill has Claude say so and ask four questions:

1. Which maintenance events apply, such as renewal every N years, annual annuities or declarations of use?
2. What triggers the due date: filing, registration or grant date, national phase entry, or another anniversary?
3. Is there a grace period, and at what cost?
4. Does a foreign associate or local agent manage this?

The answers are stored under `custom_rules:` in the register, `portfolio.yaml`, and applied to future assets in that jurisdiction, so the company's next mark there uses the same rules.